# Code review: gateway aliases in a Claude Desktop on 3P model list

This proposed `inferenceModels` value lists the picker's models for a gateway deployment of Claude Desktop on 3P. Both Sonnet IDs serve Claude Sonnet 5, and `acme-deep` serves Claude Opus 4.8.

```json
[
  {"name": "acme-general", "behavesAs": "sonnet-5"},
  {"name": "acme-claude-sonnet-4", "behavesAs": "claude-sonnet-5"},
  {"name": "acme-deep", "behavesAs": "claude-opus-4-8"}
]
```

**Entry 1.** `behavesAs` names the Claude model behind an ID that the app cannot identify, and gives the ID that model's effort levels and limits. A family name without `claude-` is ignored, so write `claude-sonnet-5`. Region prefixes, dates and upper case are accepted. The picker also ignores a model that Claude Desktop does not know.

**Entry 2.** The `name` contains a Claude model name with its version, so Claude Code uses Sonnet 4 and ignores `behavesAs`. If the ID served Sonnet 4, `behavesAs` should name that same model. It serves a different model, so rename it to contain no version.

**Entry 3.** Add `anthropicFamilyTier`, which states the tier a model stands in for (`sonnet`, `opus`, `haiku`, `fable` or `mythos`). The alias `opus` then uses this model. The tag matters for Auto mode too: until its built-in check ends, Auto mode on a gateway needs `claude-sonnet-5` in the list, or an Opus or older Sonnet entry tagged by tier.

```json
[
  {"name": "acme-general", "behavesAs": "claude-sonnet-5",
   "anthropicFamilyTier": "sonnet", "isFamilyDefault": true},
  {"name": "acme-coding", "behavesAs": "claude-sonnet-5",
   "anthropicFamilyTier": "sonnet"},
  {"name": "acme-deep", "behavesAs": "claude-opus-4-8",
   "anthropicFamilyTier": "opus"}
]
```

Two entries now share `sonnet`. `isFamilyDefault` marks the one the alias resolves to; without it, the first one listed is used.